**True or false: five claims about tool execution in Claude Managed Agents**

**"In a `self_hosted` environment, every prebuilt tool runs on my infrastructure."**
False. Your worker supplies and runs the file and bash tools of `agent_toolset_20260401`, but `web_search` and `web_fetch` stay on Anthropic's servers. That placement holds for both environment types.

**"In a `cloud` environment, I do not need a worker for `bash` or the file tools."**
True. There Anthropic runs them on the session's container.

**"My application has to execute MCP tool calls."**
False. MCP tools are the capabilities that connected MCP servers expose, and Anthropic's orchestration layer runs them. The developer grants access one server at a time through `mcp_toolset`.

**"When `agent.custom_tool_use` arrives, my application should run the tool right away."**
False. Custom tools are handled by your application, and the handling starts with a check. Read the event's `evaluated_permission` first. Only when the call is allowed do you run the tool and answer with a `user.custom_tool_result` event.

**"The web tools stay off until I name them."**
False. Consider this entry:

```json
{ "type": "agent_toolset_20260401" }
```

It enables all eight built-in tools, `web_fetch` and `web_search` among them. Relying on the environment's `networking` option to contain them works in one case only, since `limited` is the sole choice that restricts the two web tools. Under any other `networking` choice, the entry above leaves them unrestricted by that setting.